Looking up the runs of beta Managed Agents deployments does not go through `client.beta.deployments` in the Anthropic TypeScript SDK, because runs have their own path, `/v1/deployment_runs`. A GET on that path returns `BetaManagedAgentsDeploymentRunsPageCursor`, and a GET with a run's ID appended returns one `BetaManagedAgentsDeploymentRun`. These two reads are the `list` and `retrieve` methods of a separate top-level beta resource, `client.beta.deploymentRuns`.

```
// GET /v1/deployment_runs
client.beta.deploymentRuns.list({ ...params })

// GET /v1/deployment_runs/{deployment_run_id}
client.beta.deploymentRuns.retrieve(deploymentRunID, { ...params })
```